The sales operations team at a software company submits a folder of instructions that helps Claude draft renewal emails. It has no scripts and no URLs, so the reviewer almost waves it through. Then he notices a step telling Claude to use a tool whose name has two parts joined by a colon.

That folder is an Agent Skill, and the colon pattern marks a reference to a tool on an MCP server:

```
ServerName:tool_name
```

The part before the colon names the server and the part after it names the tool. In the enterprise risk tier assessment for Skills, MCP server references are a High-concern indicator because they extend access beyond the Skill itself.

The reviewer should therefore record the reference as a High finding before approving deployment, and include it when listing every command, file operation and tool reference that the Skill instructs Claude to use.